**Bun in the Claude Code base action**

Bun is the runtime that the Claude Code base action uses, both for development and for execution. The base action is the GitHub Action in the `base-action` directory of anthropics/claude-code-action that runs Claude Code within GitHub workflows. Its CLAUDE.md lists the use of Bun among the key design patterns, and it notes among the important technical details that the project has a strict TypeScript configuration with Bun-specific settings.